An engineering consultancy has three plugins to fix: a company proposal writer, a personal calculation helper built by one engineer, and a standards checker kept in a repository. The developer hopes one script can update them all.

Claude Platform's Plugins API can upload to only one kind. The route depends on the owner and the marketplace:

- **Organization-owned, `manual` marketplace:** Upload a version through the API. If the plugin is not pinned, members can lose it to content scanning after the upload.
- **Member-owned, `manual` marketplace:** The API cannot upload to it. The owner stores new versions in claude.ai.
- **Marketplace synchronized from Git:** Change the files in the repository, and the next synchronization stores the version. Someone who manages the marketplace can start a synchronization in claude.ai; the API cannot.